**Random artifact invite from a stranger on Claude. If I report it, will they know?**

They won't. The sender isn't notified when you report an invitation to a Claude artifact.

You can report from either of two places: click "Report this invitation" in the email, or click "Didn't expect this? Report this invitation" on the invitation page. Reporting declines the invitation, so no separate step is needed to turn it down.

It also has a lasting effect: after you report, that person can't invite you by email again. Keep that in mind if the sender might be someone you expect to work with. Email invitations are a beta feature.